# Billing questions about the Claude API web fetch tool

**Is there a fee for each fetch?**
No. Web fetch, the tool that lets Claude retrieve webpages and PDFs, carries no additional charge on the Claude API. The bill covers standard token costs for whatever fetched content becomes part of the conversation context.

**Then why does the response count fetches?**
The Messages API reports the count as usage information, next to the token figures:

```json
{
  "usage": {
    "input_tokens": 25039,
    "output_tokens": 931,
    "cache_read_input_tokens": 0,
    "cache_creation_input_tokens": 0,
    "server_tool_use": {
      "web_fetch_requests": 1
    }
  }
}
```

Here `web_fetch_requests` shows one fetch, and the token fields show what is paid for.

**How many tokens does a fetch typically bring in?**

| Content | Size | Approximate tokens |
| --- | --- | --- |
| Average webpage | 10 kB | 2,500 |
| Large documentation page | 100 kB | 25,000 |
| Research paper PDF | 500 kB | 125,000 |

By these figures, one research paper weighs about as much as fifty average webpages.

**Can a single oversized document be kept from inflating costs?**
The `max_content_tokens` parameter exists for that purpose. It protects against inadvertently fetching large content that would consume excessive tokens. Choose a limit that matches the use case and the budget, and set it on the `web_fetch` tool definition.

**Does batching change what a fetch costs?**
Web fetch can be included in Message Batches API requests. Its tool calls are priced there the same as in regular Messages API requests.